Crafted payloads pose a denial-of-service risk to a Model Context Protocol (MCP) deployment that uses the Streamable HTTP transport. The recommended mitigation is to turn away any request whose headers are oversized or excessive at an early stage, ahead of both Base64 decoding and parsing of the body. This guidance has SHOULD strength and comes from SEP-2243, HTTP Header Standardization for Streamable HTTP Transport, created on 2026-02-04. The SEP is a Final, historical record, so changes made afterward appear only in the current specification and its changelog.